After a test run of a Claude skill, the next step belongs to you rather than to Claude. A skill is a set of written instructions that Claude opens when a job matches it, and its output needs your own judgment. Copy the output into a document and keep editing until it is the version you wanted. If it is already that good, run the skill again on something harder.